**Archived operator service account: the recovery order**

An archived operator service account, the account that billed a Linked billing app's customers (beta), is replaced in this order:

1. Unlink every linked customer in the Claude Console. The unlink endpoint needs the archived account, so it can't do this.
2. Create a new service account and federation rule, with membership in the app's default workspace.
3. On **Client authentication**, click **Change** under **Operator service account**, select the account, and click **Change service account**.
4. Authenticate the back end as it and wait a few minutes.
5. Have each customer link again.